**Q: When does the Zoom plugin pick the Video SDK?**

Only when you are building a custom session product rather than a Zoom meeting. That condition comes from `zoom-general`, the cross-product routing skill in the partner-built Zoom plugin for Claude, found in the anthropics/knowledge-work-plugins repository. Its SDK vs REST matrix maps "Build custom video UI/session app" to `zoom-video-sdk` and says not to route that work to the Meeting SDK or to REST meeting links. If your custom interface wraps a real Zoom meeting on the web, the condition is not met, and the skill points to `zoom-meeting-sdk-web-component-view` instead.